Noor runs a protein biochemistry lab and wants to get serious about using Claude, but her free time comes in five-minute gaps between incubations. A week-long training program is out of the question.

Claude Academy's course "AI Fluency for Scientists (beta)" suits that schedule. It is a structured program that teaches how to approach work in an AI-fluent way, and it has 40 lessons that add up to about 3 hours. A single lesson runs 2 to 7 minutes, so Noor can finish one while a gel runs. Most lessons are hands-on exercises done in Claude, which means she needs Claude open as she goes. She should know two things before starting: the course is in beta, and it awards no completion badge.